Route entries under `gateway.config.routes` in the Helm `values.yaml` tell a Claude Enterprise MCP tunnel stack which internal servers it forwards to, and the stack needs at least one entry. The key is a name built from lowercase letters, digits, and hyphens. The value is an internal URL in the form `scheme://host:port`, without a path. For an `https://` URL, the proxy settings must also have `include_system_cas` or a mounted `ca_file`.

```yaml
gateway:
  config:
    routes:
      search: http://10.0.12.7:9000
```